When a Claude Code plugin skill needs more material than its SKILL.md definition holds, the extra content can live in the same skill directory. Reference materials go in a `references/` folder (for instance `patterns.md`), example files in `examples/` (for instance `sample.md`), helper scripts in `scripts/` (for instance `helper.sh`), and additional documentation in a README.md. None of these is required. The arrangement is the one described by `example-skill`, the reference template in anthropics/claude-plugins-official.